Amara, a data engineer at a university, is designing a table that will store one row for each Slack workspace where Claude is set up. She needs to know which columns the incoming JSON can fill.

The beta Claude Tag method List Slack Workspaces in the Claude API (`GET /v1/organizations/claude_tag/slack_workspaces`) answers a successful call with HTTP 200 and a JSON object that has two members. `data` is an array of workspace objects, and `next_page` is a cursor that is null on the last page.

Each workspace object holds seven fields:

- `id`, which starts with `slws_`
- `type`, always `"slack_workspace"`
- `created_at` and `updated_at`, both date-times
- `slack`, containing Slack's own `workspace_id`, such as `T0123ABCD`
- `settings`
- `sources`, the level each setting comes from

A workspace that is removed and set up again gets a new `id`, so Amara should also store `slack.workspace_id`.